**Q: We run Claude Code on Amazon Bedrock. AGENTS.md is ignored. Version problem?**

It may be. Print your installed version first:

```bash
claude --version
```

Reading `AGENTS.md`, the instructions file Claude Code can use in place of CLAUDE.md, needs v2.1.277 or later. Meeting that minimum isn't always enough, though. Before v2.1.281, certain sessions were unable to load `AGENTS.md` at all, and sessions on Amazon Bedrock were among them, as were sessions with telemetry disabled. If your team's number falls below v2.1.281, update to v2.1.281 or later and try again.